When a repository's settings files name a claude.ai Project for usage reports and Claude Code doesn't pick it up, folder trust is one thing to check. Either the repository's folder or a folder above it whose trust covers the repository has to be trusted. A `claude -p` run or an SDK run needs this trust to be in place beforehand; otherwise it doesn't read the `attributionProject` key from the repository's files.